**Worked example: mapping a purchase to Shop by Razorpay's tools**

Razorpay's Claude marketplace listing, Shop by Razorpay, says users can browse, compare, add to cart and check out. The example below matches each stage of an imagined purchase to the tools whose names fit it.

*Finding and comparing.* A shopper is choosing between two products. The product-discovery tools are `search_products` and `get_product_details`, which correspond to looking for items and examining one more closely.

*Building the cart.* Once the shopper picks an item, `add_to_cart` is the matching tool. A change to an item already in the cart corresponds to `update_cart_item`, and dropping an item corresponds to `remove_from_cart`. To see the cart's contents there is `view_cart`, and to start over there is `clear_cart`.

*Handling offers.* Three tools deal with offers. The shopper can look at them through `get_offers`, use one with `apply_offer`, and take one back off with `remove_offer`.

*Paying and following up.* Four tools cover checkout and orders: `get_address`, `create_checkout`, `complete_checkout` and `get_order_status`. Checkout itself takes place via Razorpay's hosted checkout pages, which Razorpay calls secure. After the purchase, `get_order_status` is the tool whose name matches a question about the state of the order.